# Review: a Windows policy file for Claude Desktop on Claude for Government

The change request says that the agency will now ship Claude Desktop versions itself, and it adds the last line to this `.reg` file:

```text
Windows Registry Editor Version 5.00

[HKEY_LOCAL_MACHINE\SOFTWARE\Policies\Claude]
"bootstrapUrl"="https://<claude-for-government-host>/gateway-api/user/bootstrap"
"disableDeploymentModeChooser"="true"
"deploymentMode"="3p"
"disableAutoUpdates"="true"
```

**The key is right, but it is half the change.** On Windows and macOS the app installs its own updates by default, and stopping that takes this key plus **Block automatic updates** on the Claude for Government Config page. Whenever the app starts with a signed-in user and can reach Claude for Government, the Config page setting decides. The registry key decides the remaining starts, such as one after sign-out. Please add the Config page step, and note that the change applies after an app restart.

**The rollback plan needs both halves.** Automatic updates return only when both are undone. Any device on a version earlier than 1.25927.0 follows the key at every start, so even signed-in users get no automatic updates until the key is gone. On those versions the Config page setting alone doesn't reliably stop updates.

**The fallback note is wrong.** It suggests that support staff enable developer mode and edit the connection in the app. This policy sets `bootstrapUrl`, so the device is managed: the configuration window is read-only with or without developer mode, and anything saved there is ignored.

**Add evidence.** On a test device, use **Help** > **Troubleshooting** > **Generate Diagnostic Report** > **Export to file**. `managed-config.txt` in the `.zip` shows the location read, each key's configured or default value (secrets redacted), and a `Parse errors` list. If it is missing, no configuration reached the app.